One connector, two skills and two commands make up a Claude marketplace plugin for scheduling social media posts. The commands are `/post` and `/queue`, and the skills are called `setup` and `social-media-scheduler`. The link to www.juzpost.com comes from the connector, which is named Juzpost. All five are listed under "What's included" for JuzPost - Social Media Scheduler.